**We told everyone to add AI disclosures to their work months ago, and hardly anyone does. People seem nervous about it. What's going on?**

AI diligence statements, which acknowledge AI's role in a piece of work and take responsibility for the output, only work if people feel safe writing them. Disclosure can feel risky for several reasons: unclear policies, judgment from colleagues, or a fear that admitting AI use lowers the perceived value of the work. When it feels risky, people respond in one of two ways. They stop using AI, or they keep using it and stop being honest about it. Both outcomes are worse than transparent use, so find out which of those risks your staff perceive.